Building an internal tool where colleagues define and edit their own AI workers, Mei types `client.` into her editor and looks for something to create and change them. Nothing at the top level seems to fit.

In the Anthropic TypeScript SDK, agents are managed under the beta namespace, at `client.beta.agents`:

```ts
client.beta.agents.create({ ...params });            // POST /v1/agents
client.beta.agents.retrieve(agentID, { ...params }); // GET /v1/agents/{agent_id}
client.beta.agents.update(agentID, { ...params });   // POST /v1/agents/{agent_id}
client.beta.agents.list({ ...params });              // GET /v1/agents
```

The first three each return a `BetaManagedAgentsAgent`, so her create, view and edit screens can share one type. `list` returns `BetaManagedAgentsAgentsPageCursor` for the overview screen. Updating is a POST to the agent's own path, and both `retrieve` and `update` take the agent ID before the request parameters.